**The host that stays required across Claude Desktop configurations**

Most of the network access that Claude Desktop needs on third-party inference changes with the settings an administrator chooses, but one requirement holds under every configuration. Unless a device was set up with the offline installer variant, the app needs one fixed host opened on the perimeter firewall before rollout. That host is `downloads.claude.ai`.